**Q: I take it the vendor-agreement-review skill in claude-for-legal only reports terms that are worse than our playbook?**

No, it looks in two other directions as well. Step 4 of Anthropic's claude-for-legal vendor-agreement-review skill, "Favorable terms and gaps," has Claude produce two short lists. The first, "Better than our standard," collects terms where the vendor gave more than the team would ask for. The skill calls these "trade bait," useful if something has to be conceded elsewhere in the negotiation. The second list, "Missing entirely," collects standard provisions absent from the contract. The most common ones, according to the skill, are assignment restrictions, audit rights (if the team wants them), force majeure and insurance requirements.